**Q: Is a text block required next to an image in a Claude request? What happens if I leave it out?**

It isn't required. With the Anthropic Python SDK, a user message can hold just an image block, where `image_data` is the base64-encoded file:

```python
message_list = [
    {
        "role": "user",
        "content": [
            {
                "type": "image",
                "source": {
                    "type": "base64",
                    "media_type": "image/png",
                    "data": image_data,
                },
            },
        ],
    }
]
```

What you get back depends on the picture. In the Claude Cookbook notebook "Best practices for using vision with Claude" (May 8, 2024), whose code calls `claude-opus-5-5`, a circle image with no question in it was sent this way, and Claude simply described it as a black circle outline with a horizontal line inside. Once a question was added to the image, Claude answered that question.